**Q: One of my MCP resources is binary. After Claude reads it through the Python Agent SDK, the `text` field just has a short note. Where did the actual data go, and how would I spot a failed read?**

Check `blobSavedTo`. The `ReadMcpResourceTool` tool returns a `contents` list, and when Claude Code saves binary content to disk, the item includes `blobSavedTo` with the path of the saved file. The `text` field carries either text content or a note about the binary content, which is what you saw. Items also have `uri` and an optional `mimeType`. For failures, look outside the list: a top-level `error` field is present when the server couldn't read the resource.

```python
{
    "contents": [{"uri": str, "mimeType": str | None,
                  "text": str | None, "blobSavedTo": str | None}],
    "error": str | None,
}
```